**`tool_removal`, `tool_addition` and pending calls**

`tool_removal` withdraws a tool in the middle of a Claude Messages API conversation, and `tool_addition` defines a new one. With async tools, a custom tool defined by `tool_addition` can have calls answered with `status: "running"` and completed later. A call whose tool has been withdrawn continues to accept late results. One constraint applies to the wait tool: any request that contains a running result or a late result needs it available after the last message, and the API returns a 400 error otherwise.